Which models will reject an edited history outright? A developer adding a model picker to a screenwriting tool needs the answer, because writers sometimes alter earlier turns while thinking blocks are sent back.

Such an edit fails the prefix check, which compares `system`, `tools`, and earlier messages with what each thinking block originally followed. Nine models have preserved thinking and run this check on the Claude API and some cloud platforms. With `prefix_mismatch_behavior` unset, they fall into two groups:

* **400 error:** Claude Fable 5.2, Claude Mythos 5.2, Claude Mythos 5.1, Claude Opus 5.6, and Claude Sonnet 5.6.
* **Possible 400 error:** Claude Fable 5.1, Claude Opus 5.5, Claude Sonnet 5.5, and Claude Haiku 5.5, where the request is either rejected or accepted with no error.

Message Batches API items are an exception: with the setting unset they get no error, and the API can drop the failing blocks.